The cost estimator for a language tutoring app is a spreadsheet of rates copied from chat messages and half-remembered blog posts. When the founder asks where the numbers came from, the developer admits that nobody knows, and several Claude models under consideration have blank cells.

Claude Platform publishes its full price list on the Pricing page: https://platform.claude.com/docs/en/about-claude/pricing. That page is the one to fill the spreadsheet from and to link in its header. Base prices are quoted as input and output rates per million tokens, written MTok, and they differ by model. Claude Sonnet 5.6 is $2 input and $10 output per MTok, Claude Opus 5.6 is $4 and $20, and Claude Mythos 5, open only to organizations verified through Anthropic's verification programs, is $10 and $50. The developer replaces each unsourced cell with the figure from the Pricing page.